**When do I agree to the legal terms for Linked billing?** *First time registering an OAuth app, and I'd like to read them before I commit.*

Read them before you create the app, because creating it is the moment you accept the Linked Billing Beta Terms, published at https://www.anthropic.com/legal/linked-billing-terms. Linked billing lets customers pay for Claude usage in your product through their own Claude organization, and those terms set out how customers are charged. The feature belongs to Claude Platform OAuth, a Beta Service: prerelease software whose endpoints, parameters, and behavior can change during the beta, and which might not be suitable for production use.